**Q: Can one Claude Code hook entry run both a quick script and an LLM review of a Bash command?**

It can. The hook-development reference in Anthropic's plugin-dev toolkit calls this multi-stage validation: a command hook (a script) and a prompt hook (LLM analysis) sit under a single `PreToolUse` entry with matcher `"Bash"`. The script supplies a fast deterministic check, and the prompt supplies intelligent analysis. In the example, the command hook has a timeout of 5 and the prompt hook has 15:

```json
{
  "PreToolUse": [
    {
      "matcher": "Bash",
      "hooks": [
        {
          "type": "command",
          "command": "bash ${CLAUDE_PLUGIN_ROOT}/scripts/quick-check.sh",
          "timeout": 5
        },
        {
          "type": "prompt",
          "prompt": "Deep analysis of bash command: $TOOL_INPUT",
          "timeout": 15
        }
      ]
    }
  ]
}
```